Two `mcpdo` commands in MCP Inspector v2 can try to launch the background connection daemon at the same moment, and exactly one of them wins. An `O_EXCL` lock file in the daemon directory decides the outcome. It is readable and writable only by its owner (mode `0600`), and its content is the process ID of the daemon. The file is named `mcpdod.lock`, after the `mcpdod` process. Following a crash, the next `mcpdo` command starts a fresh daemon that reclaims the leftover lock.